**Design note: a Claude setup for a large body of reference material**

*Situation.* A documentation team on Claude's Team plan wants to chat with Claude about a big collection of style guides and past articles over many long sessions. The constraint is the context window, the token capacity of a conversation. The reasoning below holds for the other paid plans as well (Pro, Max, Ultra, Enterprise).

*Decision 1: work inside a project.* Projects use retrieval-augmented generation (RAG), which loads only the relevant content into the context window. That is what lets Claude work with larger amounts of information.

*Decision 2: write short project instructions.* The instructions will cover three things: general context about the project, key guidelines and Claude's role. Claude performs best when project instructions are used for those purposes, and keeping them concise helps the team use the available context space well.

*Decision 3: watch the number of active tools and connectors.* Both are token-intensive. Each writer keeps an eye on how many are active so that more context remains available.

*Decision 4: enable code execution.* Automatic context management requires it. Once it is enabled on a paid plan, Claude summarizes earlier messages as a conversation approaches the window limit, making room for new content, and most conversations can then continue indefinitely.

*Known limits.* Automatic context management is not a guarantee. In rare edge cases, such as very large first messages or system errors, a writer may still run into a context window limit.